**Q: My manager asks what we'd actually get for paying for fast mode on the Claude API. How should I frame the measurements?**

Fast mode gives faster output at a higher cost, and any measured latency lever that costs money calls for two results side by side. The first is the best configuration that costs no more than you pay today. The second is the best configuration within your cost limit.

The first shows what your changes deliver with no money added, and the gap between the two is what the extra dollars buy. If one configuration wins both categories, say so. If there is a latency target, state whether each result meets it. Recommend one, explain what would change the choice, and let your manager decide.